Imagine the trial run of a Claude app's eval writes a row in which `usage` holds zeros. Launching all N cases at that point repeats the gap on every row, and recovering the values afterwards is usually impossible. The same holds for a missing `model`, a missing trace file or an empty guardrail field that the user chose to track. The claude-api skill's build-eval workflow therefore has the runner repaired first, and it moves on only after one pilot row is complete, with every field that reporting needs present and non-trivial.